`/claude-api` can be used to have Claude check what would break in a move to Claude Sonnet 5.6. The full command names the target model ID and tells Claude to leave the code as it is:

```text
/claude-api list what breaks moving to claude-sonnet-5-6. Don’t edit code.
```

It asks for a list only, which is useful because several Claude Sonnet 5.6 changes can break code written for Claude Sonnet 5.5.